**My Zoom webhook integration is broken and I don't know where to begin. Does the Zoom plugin for Claude have anything for troubleshooting?**

It has two files for this, both linked from the `setup-zoom-webhooks` skill of the Zoom plugin in anthropics/knowledge-work-plugins.

Start with `RUNBOOK.md`, a set of 5-minute preflight checks meant to be run before deep debugging. For specific failures, `troubleshooting/common-issues.md` covers three areas: signature verification, retries and URL validation. If your endpoint rejects requests because the `x-zm-signature` header does not match your computed hash, for example, that falls under signature verification in the common-issues file.